Two engineers who initialize the same Anthropic Terraform provider configuration should end up on the same provider release. Terraform makes its choice during `terraform init`, where it takes the newest release and saves a record of it. That record is the file `.terraform.lock.hcl`, so it belongs in your commits. With the file shared this way, all machines keep using one release, and that holds until `terraform init -upgrade` is run.